**I see restatement_requested set to true on a bid. That only means a request was drafted, and the buyer still has to send it, right?**

Right. In the claude-for-manufacturing plugin's supplier-bid contract, `restatement_requested` becomes true once a restatement request has been drafted for the buyer to send. The contract's words are "Drafted, not sent." The flag sits beside two other required fields on the supplier bid record. `conformance` is either `conforming` or `off_format`. `fields_missing` is a list naming every mandated field the supplier did not supply, and it is present and empty only for a conforming bid.